**How to Set Up and Maintain the Productivity Plugin**

These steps cover the Productivity plugin from the Claude marketplace, following the behavior that its listing describes.

**Initialize the plugin.** Run this command:

```
/start
```

It initializes three things: your tasks, your memory, and the visual dashboard.

**Connect your work tools.** The plugin reaches outside tools through MCP connections. Five kinds of tool are named in the listing: chat, email, calendar, knowledge base, and project tracker. Connecting them via MCP gives you automatic discovery of action items and syncing of tasks.

**Add tasks as you talk.** The plugin manages a task list written in markdown. You add to it naturally, in the course of conversation with Claude. Claude reads that list, writes to it, and executes against it. It also tracks the status of tasks, triages stale items, and syncs with external tools.

**Run a quick review.** When you want a fast pass over your tasks and memory, use:

```
/update
```

This command does two things. It performs a quick triage of stale items, and it checks for memory gaps. Memory here refers to the workplace context that the plugin builds up about your work.